A solo developer building a recipe-planning agent stalls on one question: which account will the agent act as when it runs, and what ID must he create first? He has no AWS role and assumes he needs one.

He doesn't. In Claude Managed Agents (beta), the execution principal for an agent's runs defaults to the Anthropic-managed service account. It's written as `{"type": "service_account"}` in the `execution_identity` field and carries no identifier, so there is nothing to look up or paste in. On `POST /v1/agents` with the header `anthropic-beta: managed-agents-2026-04-01`, leaving the field out, sending null, or sending that object all store the same default.

```json
{
  "model": "claude-sonnet-5-6",
  "name": "Recipe planner",
  "execution_identity": {"type": "service_account"}
}
```

The other choice, `aws_role`, is an AWS IAM role principal, and only that one takes a `role_arn`.